**The key beats the token when both come from the environment (PHP, Ruby)**

The API key is the credential sent when a PHP or Ruby client for Claude API version `2026-10-21` receives no credential argument and finds both environment variables. The token isn't kept: `client.auth_token` is `nil` in Ruby, and the `authToken` property is empty in PHP. Until you unset the variable you don't need, each process reports the overlap once, and a PHP web server does so for every request. Ruby writes through `Kernel#warn` to standard error, PHP through `error_log()`, and the text is `Anthropic: ANTHROPIC_API_KEY and ANTHROPIC_AUTH_TOKEN are both set. Using ANTHROPIC_API_KEY.`